**Q: What's the command to delete a compromised MCP tunnel's credentials on Helm (Claude Enterprise), and how do I verify it worked?**

First list the Secrets with `kubectl -n mcp-tunnel get secrets`. Then edit the `delete secret` line below so that it names every credential Secret you found, whether it holds a token, a certificate authority (CA), or a certificate. As written, it names only two.

```bash
kubectl -n mcp-tunnel delete secret mcp-tunnel tunnel-connect
kubectl -n mcp-tunnel get pods,secrets
```

The second command is the check. Its list should show nothing from this install, apart from any renewal pods that stay on Argo CD, which are finished pods of the `mcp-tunnel-cert-renew` CronJob. Use the install's own cluster context, and its own name if that isn't `mcp-tunnel`.